**Q: Got `region_not_supported` from a Claude API beta endpoint. What triggers it, and where do I look?**

The trigger is a region code in the request that the control does not take from your organization. The wording in the Claude API beta reference is specific on that point: "The request names a region code that the control does not take from this organization." Look at the error message first, since it names the field.

This code comes with HTTP status 400. Its details object is `BetaRegionNotSupportedErrorDetails`, which has one field, `error_code`, with the value `"region_not_supported"`.